**Q: New to audit here. Everyone gets nervous about the phrase "material weakness." How does the SOX testing skill in Anthropic's finance plugin define it?**

In the finance plugin's sox-testing skill, from Anthropic's knowledge-work-plugins repository, a Material Weakness is a deficiency, or a combination of deficiencies, such that there is a reasonable possibility that a material misstatement will not be prevented or detected on a timely basis. The threshold in that wording is a "reasonable possibility." A deficiency, in the skill's terms, is a control that does not let management or employees prevent or detect misstatements on time. The skill ranks Significant Deficiency as less severe than Material Weakness. Its assessments need review by qualified financial professionals before use in audit documentation.